**New admin here. How do I actually get the offline Claude Desktop file for Linux, and what computer do I use?**

Use an internet-connected computer with `curl`, `dpkg-deb` and `gpg` 2.4.1 or later, such as one running Ubuntu 24.04. Start in an empty folder and download both the offline package of Claude Desktop on third-party (3P) and its signature:

```bash
arch=x64
url=$(curl -fsS -o /dev/null -w '%{redirect_url}' "https://api.anthropic.com/api/desktop/linux/$arch/offline/latest/redirect")
curl -fo claude-desktop-offline.deb "$url"
curl -fo claude-desktop-offline.deb.asc "$url.asc"
```

For Arm devices, change `x64` to `arm64` in the first line. If your fleet has both kinds of device, use a separate folder for each architecture. When the commands finish, the current folder holds the package, `claude-desktop-offline.deb`, and its signature, `claude-desktop-offline.deb.asc`.